`always_allow`, `always_ask` and `auto` are the nested options of `permission_policy`, the permission policy for tool execution, in the Anthropic Terraform provider's `anthropic_beta_agent` data source for Managed Agents agents. Under the `bash` and `edit` tools, the nested schemas of all three list no attributes of their own. The schema for `tools.agent_toolset_20260401.configs.bash.permission_policy.always_ask`, for instance, is empty.